The file `.claude/hillclimb/<flow>/_state.json` lets you override the columns of a hillclimb eval report. The built-in adapter, which reads a run directory and produces the hillclimb/v2 state for the renderer, passes `perf_fields` (runtime fields) and `metrics` (grading criteria) through from that file when present. No custom adapter is needed for this.

```json
{
  "metrics": [{ "id": "correct", "kind": "binary" }],
  "perf_fields": [{ "id": "cost_usd" }, { "id": "tool_calls" }]
}
```